# Error reference: `auth.claude.com` refusals after editing a Linked billing app

Three error codes show up when you edit an OAuth app that uses Linked billing, the beta Claude API feature that bills Claude usage to a customer's own Claude organization. The operator service account is the account that your back end uses to bill customers. The default workspace is where requests with customers' own access tokens run.

## `invalid_scope`

This error answers a pushed authorization request. One cause is that the request names a scope the app doesn't have. The other is timing: you changed the app's scopes in the last few minutes and `auth.claude.com` hasn't received the change. In the second case, wait and resend.

## `unauthorized_client`

Once the operator service account has been changed or archived, every refresh of a working token gets this error. After an archive, a token that was already revoked or expired can get it too.

## `invalid_grant`

- **Operator changed:** tokens that were already revoked or expired get this error.
- **Operator archived:** such tokens can get either `invalid_grant` or `unauthorized_client`.
- **Earlier default workspace archived too soon:** refreshes get `invalid_grant` until you choose a new default workspace. Stop refreshing those customers immediately, because after you choose one, a refresh ends the connection. Customers with no refresh token lose their access token within a few minutes but stay linked after the new workspace is chosen.

## Every code exchange is refused

Check whether the operator service account was archived. Until the app has a new operator, nothing can bill as the app and `auth.claude.com` rejects all code exchanges. The Claude Console reports that the service account no longer exists and offers a **Delete app** button. You don't need to delete the app.